Two siblings share a catering business and build its tools together. One never wants to think about which AI is answering. The other likes to decide for himself and worries that the platform will take the choice away.

Base44, the app-building platform they use, serves both habits. It offers smart routing, a feature that automatically uses Claude for the tasks where its strengths apply, namely starting new apps and refining interfaces. The first sibling can describe a new menu planner or ask for a cleaner screen and leave the selection to the platform.

The second sibling loses nothing, because users keep full control to override these defaults and choose their model directly. Anthropic's case study on Base44 notes that many users choose Claude manually, and that they frequently select it for beginning apps and refining interfaces.